The worker thread that runs installed mods in Claude Code has a crash limit. A mod is a plugin that runs code inside Claude Code with the permissions of the user who installed it. If that worker thread crashes three times, Claude Code can unload every mod that isn't built in. An organization's own mods are in that group too, including a policy mod deployed through managed settings to allow, refuse or record what other mods do. After such an unload, the session keeps running without the policy mod.